Some product lawyers are brought in by product managers, while others learn of a launch from the launch calendar, and the lead time they get may or may not be enough. Anthropic's product-legal plugin asks about both during setup, along with where launches are tracked, naming Jira, Linear, Asana and a spreadsheet as possibilities. These intake questions are written for Claude to ask in the review-process part (Part 2) of the `cold-start-interview` skill, published in the claude-for-legal GitHub repository.